**Our prompts are hardcoded all over the repo. Can Claude Code get them into Langfuse?**

With the Langfuse plugin, it can. The plugin includes a prompt migration skill for moving hardcoded prompts into the managed prompt system of Langfuse, the open-source LLM engineering platform for tracing, prompt management and evaluation. The skill inventories the prompts in the codebase, taking stock of the ones that are there, and moves them to Langfuse with versioning and labeling. To start it, ask Claude in plain language; one of the example requests in the plugin's marketplace listing is "Migrate my hardcoded prompts to Langfuse".